# Design note: network and device configuration for Claude for Government

This note collects four November 2026 changes to Claude for Government that matter to teams who manage devices, firewalls, and secure web gateways.

## Settings address

Devices get their settings from the address in `bootstrapUrl`. Release 2026.11.10.1 removed one address as a breaking change:

```text
Removed:     an address ending in /gateway-api/bootstrap
Documented:  an address ending in /gateway-api/user/bootstrap
```

A device still pointed at the removed address gets no settings, so audit deployed values for the missing `/user` segment.

## Web search path

Release 2026.11.03.1 changed how Claude Desktop and Claude Code connect to web search. Where a firewall or secure web gateway rule allows web search by URL path, add the agency's Claude for Government address followed by `/gateway-api/mcp/web-search` to that rule. Claude Desktop asked members with web search on to relaunch once after the release. After **Sign out everywhere**, a relaunch brings web search back.

## File names in imports

A network filter may block files whose names end in `.wfm`. Release 2026.11.05.1 changed imports from Claude for Government Web into Claude Desktop to leave such uploaded files out. The chats and projects that held them still import, minus those files, so an absent `.wfm` upload after an import is the designed result.

## Stalled readers

Release 2026.11.04.1 changed the API to end a long response when the client stops reading it for 30 seconds. The condition is the pause in reading. When a long response is cut off, check whether the client stopped reading for that long.